Some newly added Claude Tag channel managers on the Enterprise plan are active at once, and others are marked **Not in effect** until someone changes their level on the Members page. The starting access level explains it. User and Claude Code user members are moved as part of being added, after a confirmation when they have other custom roles, and members on other levels aren't. The move needs **User Management** at **Can manage** if a Claude Tag admin does the adding, and it's skipped under identity provider management. The destination level is **Custom roles**.